**`send_to_parent` in a specialist team**

`send_to_parent` is how specialist subagents deliver results to the coordinator agent in the Claude Cookbook multiagent recipe for Claude Managed Agents (beta). The format of each report is set in the specialist's system prompt, which ends with an instruction spelling out the JSON shape to return. The case-study picker, which chooses the two best matches from a library, has this closing line:

```
Return via send_to_parent: {"picks": [{"file": ..., "customer": ..., "why_relevant": ...}, ...]}
```

The researcher and the pricing modeler have their own shapes, written the same way.